A comic-book shop's recommendation bot runs on one rented server that has no domain name. The owner's developer drafts a registration for Anthropic's notifications, with a plain `http://` address made of numbers and an empty list of topics to fill in later.

That draft breaks several rules of organization webhooks, a beta feature on the Claude API (header `webhooks-2026-10-07`) managed through the Admin API under `/v1/organizations/webhooks`. The endpoint's `url` must use HTTPS on port 443 and a public domain name, not an IP address. The `enabled_events` field, an array of strings naming the event types that the endpoint receives, must hold at least one entry in a create request. Valid values look like this:

```json
{
  "url": "https://example.com/anthropic-webhooks",
  "enabled_events": ["external_storage.failed"]
}
```

The server therefore needs a public domain name and HTTPS on port 443 first.